Code review at a survey-analysis company catches a risky line: a dictionary lookup that throws an exception when Anthropic's explanation for limiting a customer isn't among its keys.

The value is the `reason` field of an enforcement action, a restriction or ban listed in `enforcement_actions` on a Claude Platform user profile. It is one of `unsupported_region`, `fraud_or_abuse`, `high_harm`, `usage_policy_violation`, `account_compromise`, or `unspecified`. Anthropic can add values to the enforcement fields, so the code has to survive one it has never seen. This Python version falls back safely:

```python
KNOWN_REASONS = {
    "unsupported_region", "fraud_or_abuse", "high_harm",
    "usage_policy_violation", "account_compromise", "unspecified",
}

def describe(reason):
    if reason in KNOWN_REASONS:
        return reason
    return f"unrecognized reason: {reason}"
```

Branches on `type` and `enforcement_status` need a default case for the same reason.